**Connector submission alongside a plugin**

A connector submission is how a remote MCP server that you run gets submitted to Anthropic's directory. It applies when your plugin points at such a server, which a plugin does by referencing the server's URL in `.mcp.json` at the plugin root. In that case, submit the plugin and submit the server as a connector too. A plugin with only a skill has no server to submit.